A freight-tracking company has an agent prototype working against the Claude API and wants to move it to Amazon Bedrock. The lead engineer asks whether the session code can be copied over unchanged.

The prototype uses Claude Managed Agents, where a session is an agent instance within an environment. The feature is in beta, and its beta header is `managed-agents-2026-04-01`. It is available in beta on four platforms: the Claude API, Amazon Bedrock, Claude Platform on AWS, and Claude Models on Google Cloud (Anthropic managed).

Bedrock is therefore supported, but a straight copy is unlikely to be enough. On Amazon Bedrock, most of the standard code samples for starting sessions need changes, and some parts of the standard session guidance don't apply. The engineer should read the guide titled "Claude Managed Agents for Amazon Bedrock" before porting anything.